Planning where to spend time during a move from Claude Opus 4.7 to Claude Opus 4.8? A prompt rewrite is not the starting point, as prompts written for Opus 4.7 perform well as they stand. Put the time into actively trying different levels of the setting that likely matters more on this model than on any earlier Opus: the effort parameter, which trades capability for faster speed and lower cost.